Claude Enterprise launched company-wide at Smartsheet, the work management software company, on the same day as Smartsheet's fiscal year kickoff. On Day 1, 272 employees completed training. Within 2.5 weeks of the launch, 49% of the employee base was actively using it. This rollout to every employee was one of three Claude deployments Smartsheet made in early 2026.